**`left_click` with a `Promise<void>` signature**

`left_click` in a driver for the beta computer toolset (Claude Python and TypeScript SDKs) needs no return value. A driver is the class you write to operate the desktop. When this TypeScript method finishes, Claude reads a short confirmation, `Clicked.`:

```typescript
protected override async left_click(
  ctx: BetaToolsetCallContext,
  input: BetaComputerLeftClickInput
): Promise<void> {
  await this.display.click(input.coordinate, input.text);
}
```

Here `this.display` is your own desktop wrapper. The method could instead hand back one line of text, which Claude would see after the confirmation in a separate text block. That option is open to every tool except `screenshot`, `zoom` and `cursor_position`.